Claude in Microsoft Foundry deployments can be hosted on Anthropic or hosted on Azure, and the hosting affects how you begin with user profiles. For a deployment hosted on Azure, contact your Anthropic account team before you send any user profile IDs. The standard Foundry steps, which are creating profiles in a Claude API organization, linking, and sending the `anthropic-user-profile-id` header, describe deployments hosted on Anthropic.